Streaming, temperature control, and structured data extraction are the means of optimizing inference that Claude Academy teaches to developers who use Claude through Amazon Bedrock. The same learners are taught automated debugging and task execution with Claude Code, Anthropic's tool for accelerating development workflows. All of this comes from one course, "Claude with Amazon Bedrock".